**Half price on Claude sounds too good. What's the catch, and could I use it behind a live chat box?**

The catch is waiting. The Message Batches API takes Messages API requests at `POST /v1/messages/batches` and processes them asynchronously, meaning that you submit the work and collect the results later. In return, all token usage is billed at 50% of standard prices. Most batches finish within 1 hour, and the maximum is 24 hours. That timing doesn't suit a chat box where someone is watching for a reply, and batch requests can't set `stream` either. It does suit work with a loose deadline, such as translating a documentation backlog, where you can plan for the 24-hour ceiling instead of counting on the typical hour.